A `409` with no `error_code` from the create-version endpoint of the Claude Enterprise Plugins API (`POST /v1/organizations/plugins/{plugin_id}/versions`) signals concurrent work on the same plugin. Either another upload to that plugin or a change to its served version, the one members receive, is still in progress. The right response is to retry shortly. It differs from `409 skill_name_taken`, which calls for resolving a skill name clash.